Jonas wrote an alert that prints "verdict went from X to Y" whenever a security sign-off is edited. On some events it fails because X or Y is missing, and he assumed his export had dropped data.

The gaps are expected. In the Compliance API's `org_security_control_attestation_updated` activity, from `GET /v1/compliance/activities`, `status` is the attested status and is absent when the attestation was cleared. `previous_status` is the status before the change and is absent when `action` is "attested", which is the case where the control had no attestation yet. Both fields are optional and nullable.

```python
before = activity.get("previous_status") or "none"
after = activity.get("status") or "none"
print(f"{activity['control']}: {before} -> {after}")
```

With those fallbacks, first-time attestations and removals both print cleanly.